# Worked example: one request through Claude Tag

An IT team has added Claude Tag (Claude in a channel, tagged as @Claude) to its help channel, connected the IT knowledge base and the ticket queue, turned on proactive replies, and given Claude the ongoing job of answering requests. The owner is the person who decides on requests that need approval.

**The post.** A week later, Ravi posts a question in the channel without tagging Claude.

**The first response.** Like most help channel requests, Ravi's first needs an answer from policy or a follow-up question about a missing detail. Claude replies in the thread from the policy in the knowledge base and files nothing until Ravi replies.

**The reply.** Ravi writes back in the thread to say he wants to go ahead. He does not type @Claude, because anyone in the thread can answer Claude without tagging it again.

**The ticket.** Going ahead requires the owner's approval. The ticketing tool is connected to the channel with write access, so Claude files a single complete ticket with the context and assigns it to the owner. The approval or refusal comes from the owner, not from Claude.

**The pattern.** Suppose requests of the same kind keep arriving. The owner adds to channel memory, where Claude keeps its instructions for the channel, who handles that kind of request and how to treat duplicates. For example:

> @Claude, remember for this channel: requests like this one go to Dana. If one duplicates an open request, point to the existing ticket.

Claude applies the instruction to every later request in the channel.